A language practice app rewrites its system prompt when a learner switches difficulty, then resends the history, including the model's earlier thinking block. Some of those requests fail with a 400 error.

The Claude API applies prefix checks to thinking blocks, and a block sent back after the system prompt has been edited can fail them. This can produce a 400 error on Claude Fable 5.1, Claude Opus 5.5, Claude Sonnet 5.5, and Claude Haiku 5.5. Anthropic's October 2026 cache tests did get such edits accepted: those requests left `prefix_mismatch_behavior` unset, and the API let their failing thinking blocks through. That result is no guarantee for the app. The developer can leave the system prompt alone and send the difficulty change as a mid-conversation system message, which also kept the prompt cache in those tests.